Going from thousands of users to millions, and from a single market to many, calls for a different kind of growth than a young startup relies on. Closeness to users, data from tight feedback loops and founder instinct steered the earlier phases; the aim now is growth that is systematic and held up by mature organizational operations. That shift in goal marks the Scale stage as Anthropic lays it out in its guide "The Founder's Playbook: Building an AI-Native Startup."